An instructional technologist at a community college is planning an app that runs inside the Zoom client. She has seen Zoom's own samples and asks whether anyone outside Zoom has published code worth a look.

The zoom-apps-sdk skill in the partner-built Zoom plugin for Claude (repository anthropics/knowledge-work-plugins) names one community entry for Zoom Apps: `harvard-edtech/zaccl`, the Zoom App Complete Connection Library. The skill classes it as a library, and it is hosted at https://github.com/harvard-edtech/zaccl.

It appears under Community, separate from the official samples by Zoom such as `zoomapps-sample-js`. The skill gives `zaccl` no last-updated date, status or SDK version, which it does give for most official samples. For a full list of community repositories, the skill points to `general/references/community-repos.md`.